Customers who don't qualify for zero data retention (ZDR) need a workspace with 30-day retention before a platform with Legacy ZDR sends Covered Model requests for them. In the Claude Console, the platform picks the workspace that serves these customers, "All other customers," from the dropdown and changes its retention. Clicking "Save" is followed by a confirmation dialog whose terms must be accepted. The option to choose before saving is labeled "Standard data retention (30-day retention)."